The connector settings in claude.ai are where you verify OAuth sign-in for an MCP server that Claude reaches through an MCP tunnel in Claude Enterprise. A connector is the entry, added by an organization Owner, that points Claude at the MCP server's tunnel hostname and path. To run the check, open your own connector settings and connect that MCP server's connector. Then sign in with the authorization server, which is your identity provider, and approve access.